**The Claude memory tool: who does what**

The memory tool lets Claude write down what it learns in files under a `/memories` directory and read them again in later conversations. It is a client-side tool. Claude issues tool calls, and your application carries them out against storage that you control. A request enables it with one entry in `tools`:

```python
tools=[{"type": "memory_20250818", "name": "memory"}]
```

Claude can ask for six operations, each identified by a `command` field:

- `view` shows the contents of a directory or file and takes `path`.
- `create` makes a file or overwrites an existing one, using `path` and `file_text`.
- `str_replace` swaps text inside a file, using `path`, `old_str` and `new_str`.
- `insert` adds text at a line number, using `path`, `insert_line` and `insert_text`.
- `delete` removes a file or directory given by `path`.
- `rename` renames or moves a file from `old_path` to `new_path`.

A call that saves a note looks like this:

```json
{"command": "create", "path": "/memories/notes.md", "file_text": "..."}
```

Because the application runs these commands, it must always validate the paths so that a directory traversal attack cannot reach other files.

Execution happens in a loop. In the Python SDK, the agent calls `client.beta.messages.create`, runs every content block in the response whose `type` is `"tool_use"`, appends the results to the conversation as a `"user"` message, and calls the API again. A response that contains no tool uses ends the loop.

The Claude Cookbook memory tutorial, written for Claude Sonnet 4.6 and dated May 22, 2025, described memory and context management as in beta and passed `betas=["context-management-2025-06-27"]` with its requests.